The coordinator is the main chat of each new Claude project on Team and Enterprise plans, where the redesigned projects are in beta. A member describes the work in the coordinator, and Claude helps manage that work and guide it to completion by creating threads, which are the separate pieces of work inside the project. Progress can be followed in the coordinator itself, or the member can open any thread and direct its details.